**Q: When I opened our repo, Claude Code asked whether to approve the MCP server in `.mcp.json`, and I said no without thinking. Now I need it. How do I undo that?**

Reset the project approvals. Run this command in your terminal:

```bash
claude mcp reset-project-choices
```

Then restart Claude Code in the project to see the approval prompt again, and approve the server this time. The same command helps if you dismissed the prompt without answering it.

After approving, run `/mcp` inside the session and check that the server shows as connected. If it doesn't appear at all, run `claude mcp list` from your shell and look for a parse warning, because Claude Code skips malformed `.mcp.json` entries.